Three replies to one request land on a junior buyer's desk. One reads $4.10 per piece with tooling included. Another is $3,180 per lot of 1,000 with tooling quoted separately at $8,500. The third offers $3.85/pc at 1,000 and $3.40 at 5,000, tooling amortized over the first order, freight collect. He cannot say which is cheapest.

Those three bids are the example in the bid-comparability reference of the supplier-quote-request skill, part of the Claude for Manufacturing plugin. The reference says the buyer will spend an afternoon normalising them onto one basis, guess at whatever was unstated, and end up comparing something that is partly his own reconstruction.

Its remedy comes earlier: specify the response format in the request itself. It argues that this makes the later comparison honest, instead of a normalisation done afterwards by somebody with an opinion about who should win.